Partway through the month, a finance analyst at a fitness-streaming startup is asked two things about the company's live video classes: what have they cost so far, and what will the whole month cost?

The `getUsageDashboard()` example in the Zoom plugin's Minutes Calculation for Billing guide (anthropics/knowledge-work-plugins) answers both for the Zoom Video SDK, billed in participant-minutes, the summed session time of every participant. It fetches the month's usage, then projects it:

```javascript
const usage = await calculateMonthlyUsage(year, month);
const projection = projectMonthlyUsage(
  usage.totalParticipantMinutes,
  dayOfMonth,
  daysInMonth
);
```

From `usage` the dashboard reports the period, total sessions, total participant-minutes and a cost from `estimateMonthlyCost(usage.totalParticipantMinutes)`. From `projection` it reports projected minutes, projected cost and daily average. The projection divides usage so far by the day of the month and multiplies by the days in the month. The cost tiers are examples; the guide says to check current Zoom pricing.